**Q: Am I right that on a shared Windows PC, another user's srt sandbox could read the parts of my profile I granted?**

Yes. In Anthropic Sandbox Runtime (srt), the sandbox account and sandbox group exist once per machine, not once per user, and the read grant on your profile goes to that group. Once any user's profile is granted, sandboxed commands started by any local user who can use the sandbox can read that profile's listed directories. Someone at another account could read your per-user tools, the listed configuration files and any directory you added with `--include`. Write grants kept on project roots work similarly: another user's sandboxed session can read a kept root, though not write it.